**Checking a tunnel's claude.ai page before you deploy an edit**

Open the MCP tunnel's page in claude.ai and look for three things before rolling out edited values or config files in Claude Enterprise. Is there a **Beta** badge? Does the page show **Beta token**? Is the **Connect tokens** section missing? A yes to any of these questions means the tunnel is a research preview tunnel. In that case, read "Upgrading from research preview" first, and only afterward turn to deploying the change.